Why does a streamed Claude API request go quiet while a tool call is being written, even though the beta tool runner has `stream: true`? By default the API holds back each tool-input parameter in a buffer, so `input_json_delta`, the delta for tool input, comes in a single burst at the end. Streaming the request does not change that. The setting that does is on the tool itself: `eager_input_streaming: true`.